Models older than 4.6 need thinking switched off, and in Claude Commerce Agents that is done by setting the effort to `None`. The same value does not disable thinking on the 5.5 models, which always think and drop to `low`. Manifests record the effort as `model.effort`, because an id given alone would run at the platform's default. The Agent SDK runtimes hand it over as `options.effort`. The config field behind all of this is `thinking_effort`.